**The `client.beta().sessions().resources()` accessor**

`client.beta().sessions().resources()` groups the Anthropic Java SDK operations on resources of a Claude Managed Agents session (beta) that already exists. A resource is something mounted on the session, such as a GitHub repository. `list(session.id())` returns the session's resources. `update(resourceId, params)` changes one of them, for example by giving a GitHub repository a new authorization token.

```java
var listed = client.beta().sessions().resources().list(session.id());
var repoResourceId = listed.data().get(0).asGitHubRepository().id();

client.beta().sessions().resources().update(repoResourceId, ResourceUpdateParams.builder()
    .sessionId(session.id())
    .authorizationToken("ghp_your_new_github_token")
    .build());
```